**Q: I've got one brand-new rep, one with a huge pile of open tasks, and one whose numbers suddenly exploded. How does Common Room's manager-report skill treat those three?**

The manager-report skill in the partner-built Common Room plugin handles each with care in 1:1 prep. A rep with no actions in the 8-week context before the last two weeks is labelled "new or returning", because the data can't separate a new rep from one back after a long gap, and isn't flagged for low numbers. A big pile alone isn't the trigger: open-task totals are often whole segments assigned automatically, so the backlog flag applies when `tasksOpen` rises week over week while tasks done fall. A value over 10× the rep's own weekly average usually means bulk or automated activity, and Claude says "verify before reading as performance".